An electrician asks how much cash he will have in a month, but the accounting system he connected shows what customers owe and what he owes without any bank figure. If that system is MYOB, the cash-flow-snapshot skill in Anthropic's small-business plugin expects this gap. It describes MYOB as supplying the receivables (AR) and payables (AP) legs only: the connection is read-only, has no bank or cash balances, and its reporting reaches back three financial years. That makes MYOB the one ledger that cannot give the opening balance. The skill has Claude pull AR aging, payables, sales totals and standard payment terms from MYOB, then ask the owner for the bank balance or take it from a processor. When nobody can supply one, the honest outcome is a forecast headed "no opening balance — net change only".